**`thread` and `always_awake`: limits on two Claude Tag reply modes**

`thread` is the reply mode that starts a session in a thread under each new top-level message from a workspace member. `always_awake` acts like `automatic` but doesn't stop reading the channel on its own. In the Claude Tag API (beta, Claude Enterprise organizations only), both have availability limits. A given channel might not offer `always_awake`. An organization might not have `thread` at all, and three kinds of channel never have it: one where Claude hasn't been used (even if the same request sets it up), a code channel, and one shared with another organization or across workspaces.